`400`, `401`, `403` and `413` each mean that one upload request to the Claude Plugins API (Create a plugin or Create a version) stored nothing, and the cause has to be fixed. `429` likewise means nothing was stored by that request; wait for the time in `retry-after`, then send the upload again. Each code describes only the request that received it. The SDK can send several requests for one call, and an earlier one might have stored the files.